The Enable API Key endpoint in the Claude API's beta organization API, `POST /v1/organizations/api_keys/{api_key_id}/enable`, turns a disabled key back on and has exactly one path parameter. That parameter, `api_key_id`, is a string holding the ID of the API key, for example `apikey_01BcDeFgHjKmNpQrStUvWxYz`. The endpoint also accepts an `anthropic-version` header, which is a string and is optional.